`GET /aiservices/scribe/jobs` lists batch jobs in Zoom AI Services Scribe under the operation ID `listBatchJobs`. The Zoom plugin's Scribe API reference in Anthropic's knowledge-work-plugins repository gives three query parameters and two response keys:

```
Query params:  state, page_size, next_page_token
Response keys: jobs, next_page_token
```

The name `next_page_token` appears on both sides, once as a query parameter and once as a key in the response.